`data_refreshed_at` sets the upper limit for `ending_at` when Claude API savings are confirmed in usage and cost reports: `ending_at` should fall at or before a `data_refreshed_at` value that has already been seen. Three further conditions apply to the before/after comparison. Both periods are read from the same API, both use the same bucket width, and both ends of each period sit on bucket boundaries.